A newsroom editor has just added an AI agent to the desk's shared space, and colleagues are already suggesting a dozen things for it to do. Claude Academy advises giving a new agent on a human-agent team one visible job first. It names a morning briefing shared to the entire team as a great task to start with. The editor can ask the agent to post that briefing to the whole desk each morning and hold the other ideas for later. Human review belongs in the plan too: for the first few days, a person should read the briefing and give the agent feedback on how effective it was. The editor or a deputy takes that role and tells the agent what helped and what missed.